**An upgrade breaks one comparison**

After a routine dependency bump, Hannah's code-review service fails to compile. The service uses the TypeScript Agent SDK, and the error points at this line, which skips files that had not changed:

```typescript
if (result.type === "file_unchanged") return;
```

Here `result` is a `FileReadOutput`, the type of the `Read` tool's result. Agent SDK v0.3.317 removed `"file_unchanged"` from that union, so code that checks for it stops compiling. The right fix depends on which Claude Code version produced the Read results. If they come only from v2.1.317 or later, the check can be deleted. If any come from an earlier version, saved results included, the code should declare the removed type itself and cast the Read call's `tool_use_result`. Hannah's service replays results stored by an older Claude Code version, so she keeps the check and takes the second route.